**Resuming subagents and picking their models in Claude Code**

Deciding whether to resume a subagent, and dynamically selecting which model a subagent runs on, both became choices Claude could make in Claude Code 2.0.28. The changelog files those two items under "Subagents". Plan mode was updated in that version too, receiving a new subagent of its own, called the Plan subagent.